Some removal steps for a Claude Enterprise MCP tunnel give directions only for Helm and Docker Compose. If your stack is managed by `kubectl apply` (Kustomize counts) or by Argo CD, the Helm directions are the ones to follow in those places, with adjustments at the stop step. Switch off automated sync on Argo CD before scaling down. With either tool, run the scale and wait commands but skip the trailing `&&` and `helm uninstall`.